Before an organization can break down Cowork usage by a label such as client, its admin has to define which tags exist. For organizations running Claude Desktop on a third-party cloud, where Cowork usage tags are in beta, that definition goes in the Claude Desktop configuration. Anthropic names this as the way to start, and the configuration key that holds the tag definitions is this one:

```
usageTags
```